**Which request headers does the memory store listing call take? Is there one for the workspace?**

Yes, there is. The Claude API's beta List Memory Stores endpoint (`GET /v1/memory_stores`) accepts three headers, each marked optional:

- `anthropic-version` is a string. The example requests use `2026-10-21`.
- `anthropic-beta` is an array of beta names. The example requests send `agent-memory-2026-07-22`.
- `anthropic-workspace-id` is a string, and it is the workspace header you are asking about.

The sample requests for the Claude API, Claude Platform on AWS and Google Cloud (Anthropic managed) all include the first two. Of those three, only the Claude Platform on AWS request sends `anthropic-workspace-id`, with the value `$ANTHROPIC_AWS_WORKSPACE_ID`.